# Performance reviews with Claude Cowork: the division of labor

Writing a performance review involves two kinds of work: assembling the record of what someone did, and judging it. Claude Cowork can take on the first kind for an engineering manager. For every report, it produces a grounded draft with links to the supporting evidence, written in terms of the career framework that the manager supplies.

A ready-made starting point exists in the Human Resources plugin, which serves people operations across recruiting, onboarding, performance reviews, compensation analysis and policy guidance, and which includes the skills `/performance-review` and `/people-report`. The `/performance-review` skill gives a review its structure, consisting of self-assessment, manager template and calibration prep. It is already set up to gather what a report did during the period and to draft against the manager's framework.

Three instructions in the prompt shape the result. The first is that each claim must have linked evidence, which makes the draft defensible when it reaches calibration. The second is to draw on the growth areas from the person's last review. With that context the review shows progress over time, and without it the review describes one quarter in isolation.

The third instruction concerns the rating. A manager who writes "Flag where I need to add my own judgment; do not write the rating" has marked the end of Claude's job. The draft gathers the evidence, puts it in order and goes no further. The rating and the other judgment calls belong to the manager.